The nightly Access Transparency check at an agricultural sensor company stops with a signature error and a few short hex strings. The engineer needs to decide between upgrading and escalating.

On a checkpoint signature failure, `axt-verify`, Anthropic's verifier for the transparency log (beta), prints the key hash of every signature on the served checkpoint. It also prints the hash of the trusted key whose signature is missing or invalid. Each hash is 8 hex digits and can be looked up in Anthropic's published key fingerprints.

Find the ECDSA key listed as signing on the run date. On a planned rotation's switch date, use the old or new key, whichever the checkpoint names. If the checkpoint has that key's hash and `axt-verify` trusts a different ECDSA key, install the release carrying the signing key. Every other case, including an unlisted hash, is a security finding for the Anthropic account representative or support.